`allowManagedModsOnly`, an option on Claude Code's built-in guard (a policy mod loaded ahead of user-installed mods), supports two policies for mods, the plugins that run code inside Claude Code. To have no installed mod run while settings hooks stay untouched, set it in managed settings and don't enable a plugin that contains a mod. To run only your organization's mods, set it and install those mods so that they count as your organization's.

```json
{
  "pluginConfigs": {
    "cc-plugin-sec-default@builtin": {
      "options": {
        "allowManagedModsOnly": true
      }
    }
  }
}
```